**I run outbound for a small sales team. What filters can I actually use when building a lead list with RocketReach in Claude?**

The RocketReach connector for Claude builds prospect and lead lists using two groups of criteria. About the person, you can filter by title, seniority, department, location, skills and years of experience. About the employer, you can filter by company size, revenue and industry. A request might, for instance, describe senior people in a given department and location who work at companies of a certain size in one industry. RocketReach names these criteria in its Claude marketplace listing, where list building appears among the connector's uses.